Twenty-four tools make up the toolset of a financial data plugin in the Claude marketplace. Several are named for markets: `commodity`, `crypto`, `forex`, `etfAndMutualFunds` and `indexes`. Others are `company`, `earningsTranscript`, `secFilings`, `form13F`, `insiderTrades`, `discountedCashFlow`, `analyst`, `ESG` and `Fundraisers`. The remainder are `calendar`, `chart`, `commitmentOfTraders`, `directory`, `economics`, `marketHours`, `marketPerformance`, `news`, `quote` and `search`. All of them belong to the FMP plugin.